**Stopping an agent session that has no timeout**

Anyone looking for a time limit on a whole session in the Claude Agent SDK won't find one, because a top-level session timeout does not exist. What you can limit is the number of turns the agent takes before stopping. The name of that setting depends on the language: Python code uses `max_turns`, and TypeScript code uses `maxTurns`.